**When Claude receives only a bare exception string from a tool**

If a custom tool fails and all Claude gets is raw exception text, with nothing about which request broke or what to try next, the handler let the exception go uncaught. The run itself carries on, because the Claude Agent SDK's in-process MCP server turns the thrown error into an error result and passes the unmodified message along. This is the outcome in Python and TypeScript alike for any exception that the handler doesn't catch.